ONCALL.md, the on-call policy template in Anthropic's On-Call Kit, says an incident exists when a human declares one. The team fills in how a declaration is made, and the template's examples are "start a thread here beginning 🔴 INC:" and "tag the pager incident ci-infra". Whatever method is chosen must match the `incidents` binding in STACK.md, the generated file that maps each capability to the tool the channel has connected. Claude may propose that something deserves an incident, but under this policy it never declares one itself.